**Claude Tag Bundle rules and limits**

The Claude Tag Bundle rules and limits govern what can go into a Bundle's plugin list. A Bundle gives Claude tools in the Slack channels and workspaces it's attached to, and it can load plugins into Claude's sessions. The rules and limits cover three things for plugins: which ones can be added, the entry rules, and the limits. A plugin that fails the conditions for adding plugins is refused by the Claude Tag API, which is in beta and available only to Claude Enterprise organizations.